**Comparison: focus modes, crawl tools and agent tools in Nimble**

Nimble, a real-time web search and extraction connector in the Claude marketplace, has three named sets that are easy to confuse. One is a set of modes and two are sets of tools.

**Focus modes (five).** The modes are shopping, social, news, geo and general. A focus mode tunes sourcing and extraction for a domain. Nimble's marketplace listing says that this tuning gives agents task-ready data, so that no extra parsing calls to a large language model (LLM) are needed. The five modes are named in the product description, and none of them appears as a tool name.

**Crawl tools (four).** Crawling is one of the capabilities that the listing names. The connector's crawl tools are `nimble_crawl_run`, `nimble_crawl_status`, `nimble_crawl_list` and `nimble_crawl_terminate`.

**Agent tools (nine).** This set is more than twice the size of the crawl set. It contains `nimble_agents_list`, `nimble_agents_get`, `nimble_agents_run`, `nimble_agent_run_async`, `nimble_agents_status`, `nimble_agents_generate`, `nimble_agents_publish`, `nimble_agents_update_from_agent` and `nimble_agents_update_session`.

**Where the two tool sets overlap.** Three endings occur in both sets: `run`, `status` and `list`. For example, `nimble_crawl_status` has a counterpart by name in `nimble_agents_status`.

**Where they differ.** Only the crawl set has a tool ending in `terminate`. Only the agent set has tools named with `get`, `generate`, `publish` or `update`. The agent set also has a run tool ending in `_async`, while no crawl tool has that ending.